A developer runs a tax-estimate assistant on several Claude models through one shared request template. She wants Claude to reason before it answers, but the settings that work on one model return a 400 error on another.

On the Claude API, that reasoning is called thinking, and the `thinking` request field configures it. What a given value does depends on the model, so a shared template needs a check per model. She can read `capabilities.thinking.types` from the Models API to see which values a model accepts.

The error `adaptive thinking is not supported on this model` means that the model has only extended thinking, which is deprecated. She can move to a model with adaptive thinking, where Claude skips thinking on requests it can answer directly, or use extended thinking until then. Adaptive thinking takes no `budget_tokens`, so she removes that parameter and sets effort instead.